`requires_action` is a state in which a Claude Managed Agents (beta) subagent's thread is blocked with pending tool calls. A `user.interrupt` against such a thread closes each pending call with an error tool result that reads "Tool execution was interrupted before completion. Please retry." The event `session.thread_status_idle` is then re-emitted directly with `stop_reason: end_turn`, and the model is not sampled.